The Connector options step of the Claude for Manufacturing plugin's `onboarding` skill includes a rule for sessions in which web search is not available, a situation the skill describes as common in Cowork and in scheduled runs. For a system with no registry row, Claude is told to say that search is unavailable and to give this answer: "not in our registry — check your vendor's docs for an MCP server". Answering from memory is forbidden, on the grounds that "a URL recalled rather than found is an invented one."